**One hash per repository in `resources` (Claude Managed Agents, Ruby SDK)**

`resources` is an array, and in Claude Managed Agents it accepts one `github_repository` hash for every GitHub repository that a session should mount. Each hash names its own `url` and `mount_path`, and each one states an `authorization_token`. In the Ruby array below, the two entries repeat an identical token value. The array is then passed as `resources:` to `client.beta.sessions.create`.

```ruby
resources = [
  {
    type: "github_repository",
    url: "https://github.com/org/frontend",
    mount_path: "/workspace/frontend",
    authorization_token: "ghp_your_github_token"
  },
  {
    type: "github_repository",
    url: "https://github.com/org/backend",
    mount_path: "/workspace/backend",
    authorization_token: "ghp_your_github_token"
  }
]
```